**Resumable Messages on Amazon Bedrock and elsewhere**

Resumable Messages is in beta on Amazon Bedrock, with AWS GovCloud excluded. On Bedrock's `bedrock-runtime`, it is reachable through InvokeModel only, not Converse, and GovCloud is excluded there too. The same beta is offered on these platforms:

- Claude API
- Claude Platform on AWS
- Microsoft Foundry
- Claude Models on Google Cloud (Anthropic managed)
- Claude Models on Google Cloud (Google managed)